Nadia leads an operations team whose staff look up reports by ID codes. Before approving a second search method next to their embedding search, she asks her developer for a concrete before-and-after comparison.

The Claude Academy course on Claude with Google Cloud's Vertex AI has one for its multi-index RAG pipeline, which merges vector search and BM25 keyword search. The test query was "what happened with INC-2023-Q4-011?".

Vector search alone returned Section 10 (Cybersecurity Analysis) followed by Section 3 (Financial Analysis). Hybrid search gave much better results:

1. Section 10: Cybersecurity Analysis, the actual incident report
2. Section 2: Software Engineering, relevant context
3. Section 5: Legal Developments, less relevant but still related

Nadia's developer can run the same comparison on the team's own ID codes by wrapping `VectorIndex` and `BM25Index` in a `Retriever` and calling `search()`.